`x-ratelimit-remaining-requests`, `x-ratelimit-remaining-tokens`, `x-ratelimit-reset-requests`, `x-ratelimit-reset-tokens` and `retry-after` are fully supported headers in the Claude API's OpenAI SDK compatibility layer, which lets an official OpenAI SDK call Claude models. All five keep the names used by OpenAI. They differ from the two limit headers, `x-ratelimit-limit-requests` and `x-ratelimit-limit-tokens`, which are not returned and whose values appear in `x-ratelimit-requests` and `x-ratelimit-tokens`.